**Replicating Anthropic's clock-in-the-prompt study. Model, settings, and when does the timer start?**

The experiments ran on September 24, 2026, with Claude Opus 5.5 on the Claude API. Every configuration used the default adaptive thinking, kept the production safety classifiers on, and set `max_tokens` to 128,000 with streaming. The baseline effort was `medium`, which is the default for Claude Opus 5.5; a single agent also ran at `low` for comparison.

The timer is the detail most likely to differ from your setup. The clock, an elapsed-seconds marker such as `[elapsed 252s]` added to the newest `user` message before each request, started at the first token of the first response. It did not start at the beginning of the task.